For each token on a Claude Enterprise MCP tunnel that your install pointed at in error, ask two things before revoking. First, did your install or one of its added hosts use the token there? Second, does any of that tunnel's installs still use it? Only a token with yes to the first and no to the second should be revoked, and the person who does so is an Owner working on that tunnel's page. This token work belongs to step 3 of the cleanup, **Revoke credentials on the wrong tunnel**.